`concepts/sdk-architecture-pattern.md` is the file that the zoom-meeting-sdk-windows skill labels "THE MOST IMPORTANT DOC". The skill, which ships in the partner-built Zoom plugin in anthropics/knowledge-work-plugins, says the file teaches a universal formula that applies to all features of the Zoom Windows Meeting SDK. It adds that a developer who understands the formula can implement any feature by reading the SDK's `.h` header files.